A founder of a three-person consulting firm has decided to start outbound selling. He needs to work out whom to approach, how to reach them, and how to fill the gaps in the thin records he keeps on target companies. He wonders whether one tool handles all three jobs.

The RocketReach plugin, according to its listing in the Claude marketplace, addresses each of them. For deciding whom to approach, the listing says users can "find the right people and companies with rich search and buyer signals." For reaching them, it offers access to verified emails, phone numbers and social profiles. For the thin records, it says users can enrich accounts. These are the listing's own claims. The capabilities come through the one-click RocketReach MCP server integration for Claude Code and Cowork, which the founder can get with the listing's "Add to Claude" button.